Every change that Claude proposes to Salesforce waits, by default, for the seller's approval before being written. Reading is limited too: a seller logs in with Salesforce credentials, and Claude sees nothing beyond what that seller's permissions grant. Salesforce itself stays the system of record. On model training, Anthropic says that customer data on Team and Enterprise plans is not used by default. These terms describe Salesforce in Claude, Anthropic's plugin for sellers.